**Worked example: a `/hookify:list` report for three rules**

The `/hookify:list` command in Anthropic's hookify plugin (from the claude-plugins-official GitHub repository) reports the rules a project has configured. A rule is a markdown file that names an event, a regex pattern to match, and a message to show. The command's instructions include a sample with three rules.

Claude starts by loading the `hookify:writing-rules` skill to learn the rule format. It then reads every rule file with the Read tool, collecting `name`, `enabled`, `event` and `pattern` from the frontmatter along with the message's first 100 characters. The first piece of output is a table with a count beneath it:

```
## Configured Hookify Rules

| Name | Enabled | Event | Pattern | File |
|---|---|---|---|---|
| warn-dangerous-rm | ✅ Yes | bash | rm\s+-rf | hookify.dangerous-rm.local.md |
| warn-console-log | ✅ Yes | file | console\.log\( | hookify.console-log.local.md |
| check-tests | ❌ No | stop | .* | hookify.require-tests.local.md |

**Total**: 3 rules (2 enabled, 1 disabled)
```

Three event values appear in the sample: `bash`, `file` and `stop`. Each is paired with a regex, `rm\s+-rf` for the bash rule, `console\.log\(` for the file rule and `.*` for the stop rule.

After the table, each rule gets a brief preview giving its event, pattern, message, status and path:

```
### warn-dangerous-rm
**Event**: bash
**Pattern**: `rm\s+-rf`
**Message**: "⚠️ **Dangerous rm command detected!** This command could delete..."

**Status**: ✅ Active
**File**: .claude/hookify.dangerous-rm.local.md
```

The report ends with a footer on managing rules, whose last line reads "**Remember**: Changes take effect immediately - no restart needed".